**Q: I assumed that opening the Zoom RTMS WebSocket was the whole job and there was nothing to send afterwards. Is that how the Zoom plugin's example works?**

No, the example sends a subscribe message first. In the quick-overview code of the Zoom plugin for Claude (anthropics/knowledge-work-plugins), the client waits for the socket to RTMS, Zoom's real-time media channel, to open and then names the media types it wants:

```javascript
ws.on('open', () => {
  // Subscribe to media types
  ws.send(JSON.stringify({
    type: 'subscribe',
    mediaTypes: ['audio', 'transcript', 'chat']
  }));
});
```

After that, a `message` handler parses each incoming message with `JSON.parse(data)` and switches on `message.type`. The sample handles five cases: `audio`, `transcript`, `chat`, `participant_joined` and `participant_left`. Its subscription covers audio, transcript and chat, and leaves out video.